Before results from a Zoom meeting reach storage or a dashboard, the example pipeline in the partner-built Zoom plugin's AI Integration guide (in Anthropic's knowledge-work-plugins repository) gathers them in one place. Transcripts, sentiment and action items are collected there, fed by the speech-to-text stage, the face/OCR detection stage and the natural language processing (NLP) stage. The component that does this collecting is labeled the Results Aggregator.